The `ANALYZE` step follows the renames in a self-hosted Claude Managed Agents restore and regenerates the statistics PostgreSQL relies on when planning queries. For Kubernetes, connect to `<database>` as `<role>` and execute `ANALYZE;`. Warnings about system tables may appear there and can be ignored. For Docker Compose, use:

```bash
docker compose exec -T postgres sh -c 'psql -U "$POSTGRES_USER" -d "$POSTGRES_DB" -c ANALYZE'
```